Host actions in an integration built on the Zoom Meeting SDK for macOS should wait until auth/signature and role alignment have been confirmed. This ordering is recommended by the Zoom plugin for Claude, which also counts start/join flows with host privileges among the common question patterns for that SDK. Both the recommendation and the question appear in `partner-built/zoom-plugin/skills/meeting-sdk/references/macos.md`, the file titled "Meeting SDK (macOS) Pointers" in the GitHub repository `anthropics/knowledge-work-plugins`.